# Approving a deletion request: a filled-in change ticket

This sample ticket shows what an approver at a Claude Enterprise organization can check when someone proposes deletes through the Compliance API.

**Requested:** remove one test chat, one PDF uploaded to a classic project, and one project document.

**Endpoints**

- The chat goes through Delete chat.
- The PDF goes through Delete file, which serves project files as well as chat files.
- The document goes through Delete project document, which takes one document ID.

**Credential.** The Compliance Access Key was created with `delete:compliance_user_data`. All three endpoints require that scope, as does Delete project. Holding `read:compliance_user_data` does not include it; the two are granted separately at key creation. An Admin API key would get 403 Forbidden.

**Impact of the chat delete.** The chat, its messages, and the files attached to those messages are removed irreversibly, and list responses stop showing the chat. This chat is in the unified Claude experience, so sessions in the cloud that were started for it are deleted as well. Sessions launched by those sessions remain.

**Command for the chat**

```bash
curl --fail-with-body -sS -X DELETE \
  "https://api.anthropic.com/v1/compliance/apps/chats/claude_chat_01H5CWunD7RpVJ5bHa8RCkja" \
  -H "x-api-key: $ANTHROPIC_COMPLIANCE_ACCESS_KEY" \
  -H "anthropic-version: 2026-10-21"
```

The file and document requests keep the method and both headers and substitute their own URLs.

**Rollback plan.** None is possible, since each of these deletes is permanent.

**Authorization.** The operator runs the commands only after the approver has given explicit authorization on this ticket.